**Q: My schema types `amount` as a float and `requests` as a non-null integer for Claude's cost report rows, and validation keeps failing. What are the real types?**

Both assumptions are off. In the legacy Claude Enterprise report `GET /v1/organizations/analytics/cost_report`, each row in a time bucket's `results` array carries `amount` and `list_amount` as JSON strings, not numbers. Both are in fractional cents: `amount` is post-discount and pre-credit, while `list_amount` is the pre-discount list price. The `currency` field is a string that is currently always `"USD"`.

The `requests` field is a number or null. It is null when `group_by` includes `cost_type` or `token_type`, so read the count from the ungrouped response in that case. The endpoint needs a Claude Enterprise plan and the `read:analytics` scope; new integrations should use `GET /v1/organizations/analytics/cost`.